"Can my wife and I fly on Saturday?" asks a customer of a hot-air balloon company. The booking backend takes `passengers: int`, and the developer keeps a small table that maps words such as "two" to numbers in case the assistant, built on `claude-opus-5-6`, sends text.

That table covers a real gap. Without strict mode, Claude might provide either of these:

```
passengers: "two"
passengers: "2"
```

Strict tool use on the Claude API makes tool inputs follow the tool's JSON Schema. With `strict: true` on the booking tool, the response contains a number:

```
passengers: 2
```

The developer declares the field as an integer in `input_schema` and sets `"strict": true` at the top level of the tool definition. Type-safe parameters are guaranteed when the stop reason is `tool_use`, so the app checks the stop reason before it passes the call to the backend.